**After I sign a member out through the Claude API, what comes back? I'm guessing an empty body.**

The body isn't empty. A successful call to the Sign Out User endpoint (`POST /v1/organizations/users/{user_id}/sign_out`, in beta for Claude Enterprise organizations) returns `200` with a `BetaOrganizationUser` object that describes the member. An example response has the fields `id`, `added_at`, `email`, `name`, `role` and `type`, with `type` set to `"user"`:

```json
{
  "id": "user_01WxYzAbCdEfGhJkMnPqRsTu",
  "added_at": "2024-10-30T23:58:27.427722Z",
  "email": "user@example.com",
  "name": "Jane Doe",
  "role": "admin",
  "type": "user"
}
```

The member remains in the organization and keeps their role after the sign-out.